After two years of weekend work, Rafael has stopped maintaining his Model Context Protocol (MCP) server for chess analysis. He wants people to stop finding it, and he would prefer that every trace of the listing vanish.

The MCP Registry (currently in preview) grants the first wish but not the second. A publisher unpublishes a server by changing its status to `deleted` with the `mcp-publisher status` command:

```bash
mcp-publisher status --status deleted --all-versions --message "Project archived" \
  io.github.my-username/my-server
```

Rafael substitutes his own server name in the last line. The `deleted` status hides the server from discovery, which solves his practical problem. Deleting does not erase anything, however: server metadata is never permanently removed from the MCP Registry, and the historical record is preserved.